"Today" and "the last N days as of this run" are the kind of date wording that belongs in a system prompt or kickoff text reused on a schedule, and a literal calendar date does not belong there. The reason is that each run of a Claude Managed Agents scheduled deployment receives the identical `initial_events`. Anthropic's launch-your-agent skill makes this relative-dates requirement one of the cadence rules in its founder interview.